A chess-analysis app sends Claude's thinking blocks back with each request, on a Claude model with preserved thinking. Its homemade summarizer condenses the opening discussion and keeps the latest moves intact. The developer wants the reasoning attached to those moves to carry over too.

A homemade summarizer can't deliver that: on models with preserved thinking, the thinking in kept turns fails the prefix check.

Compaction on demand, the Claude API beta in which Claude writes the summary on the server when the app requests it, does let kept turns keep their thinking, under certain conditions. It uses the `compact-2026-09-04` header and the top-level `compaction` parameter. The conditions appear under "Compaction and preserved thinking," and they matter only when the app sends thinking blocks back on such a model and either keeps recent turns or compacts in the background. The chess app qualifies, since it returns thinking and keeps recent moves.